How does Claude find out I said no?

"Curious about the mechanics. In my Go app, built on the Anthropic SDK's beta tool runner, a handler asks a user before sending an email. If the user refuses, do I need to write a message to Claude explaining that?"

The runner reports it for you. Your approval gate, the check at the top of the handler, returns an error:

```go
if !approved(input.To) {
    return anthropic.BetaToolResultBlockParamContentUnion{}, fmt.Errorf("denied by the user: %s", input.To)
}
```

That error goes back to Claude as an ordinary `tool_result` with `is_error: true`. Because the handler returns at this point, before it reaches the code that sends, no email goes out. `approved` is your own function here, and it has to tolerate parallel calls, because one turn's handlers run concurrently.